**Our finance team says the gateway's spend numbers don't match our contract. Can we fix that?**

We run a Claude apps gateway with spend caps, and the totals look like public prices. We negotiated different rates.

Yes. By default the gateway's spend meter charges USD list price. Add the optional `pricing` block to `gateway.yaml`, the gateway's configuration file, to tell the meter what to charge instead. Spend caps and the `/effective` endpoint then reflect your contracted rates. The amounts stay in USD and remain an estimate. The block needs Claude Code v2.1.227 or later on the gateway server, plus an `admin:` block or, in v2.1.268 or later, a `managed:` block with at least one policy.